**Which triage actions does the Spark plugin give Claude?**

Triage here means sorting and routing messages in the inbox. With the Spark plugin, Claude can archive, pin, snooze, move and label messages, mark them as done, share them with the team, and assign or delegate them. These actions fall under write access, which covers drafting, triage and contact management, and they work only where you have enabled write access. Each account and shared inbox has its own access level, configured in Spark Desktop > Settings > AI Agents.